Players in a text adventure game type several actions during a round, and the game should ask Claude for narration only when the round closes. The developer keeps a side buffer of pending actions and merges it by hand before each call. With the SDK helper for message threads (Claude API beta, header `message-threads-2026-08-12`, which holds the conversation on the server so that each turn sends only new messages), the buffer can go away.

The helper has a method that adds messages without sending a request: `thread.append(...)`. C# and Go spell it `thread.Append(...)`, and PHP uses `$thread->append(...)`. The game calls it for each player action as the action arrives, and no API request is made. The appended messages stay staged in the helper and go out with the next turn, when the round ends.